Waiting a stated number of seconds and backing off are two separate retry tactics, and the failure type decides which comes first. For a 429, hold for no less than the seconds given in `retry-after`, resend, and add backoff should the 429 recur. For a timed-out request or a 5xx, go straight to resending with backoff. Claude Enterprise clients apply this to the Compliance API's Delete project endpoint on new-experience claude.ai projects, unless `x-should-retry: false` forbids a repeat.